For an hour, Beatrix, a freelance translator, described a painful breakup to Claude. Now she wants to text a support line from the notice that appeared, and she expects the person answering to have read the whole chat already.

They won't have. Anthropic does not send Claude conversations to crisis helplines or to Koko, the nonprofit that provides the safety plan tool in Claude's crisis support resources. Neither one has any information about what she discussed with Claude or any details about her account. If Beatrix wants a helpline responder to know the background, she will need to tell them herself, sharing only what she is comfortable with, and she can remain anonymous. The same applies if she makes a safety plan, a short personal guide for hard moments: Koko sees nothing from her Claude conversations or account.